**Keeping one person's event out of another's hands**

Jun administers a room booking MCP (Model Context Protocol) server where every employee signs in with their own account. Someone pastes an event's ID into a company-wide chat channel, and Jun realizes that the tools accept the ID from anybody who has it.

The ID is a handle, which Claude sends so the server can find a record. When people sign in to an MCP server with their own accounts, the server should save who may use each handle. The list might hold only the creator, or everyone on a team. The server then refuses any request from a person who isn't on that list.

To identify the sender, Jun's code reads the `subject` field of the OAuth access token that comes with the request. That field has to be set first, because until then `subject` is `None` for everyone.